**How to connect a cloud service to Claude**

A web connector links Claude to a cloud service, such as Asana, Slack or Google Drive, so that Claude can work with your data there. On Team and Enterprise plans, an organization Owner needs to add the connector for your organization before you can connect it.

1. **Find the connector.** Open Anthropic's connector directory, or look from inside Claude. In any chat, click the + button in the lower left of the chat window and select Connectors. You can also browse under Customize > Connectors in the left sidebar.
2. **Click Connect** on the connector you want to add.
3. **Authenticate.** You are redirected to the service's login page, where you sign in with your existing credentials.
4. **Grant permissions.** Review the specific permissions Claude requests, then authorize access. You are allowing Claude to read, and sometimes modify, data in that service. The permissions are specific to what the connector needs, and you can toggle individual ones on and off within each application's menu.
5. **Test the connection.** Return to Claude and send a simple request such as "Can you access my [tool name]?"

After setup, Claude considers your connected tools when it responds, so plain-language requests are enough:

- Asana, Linear or Jira: "What are my highest priority tasks due this week?"
- Slack or Gmail: "Find the email thread where we discussed the vendor contract"
- Notion, Google Drive or Confluence: "What does our style guide say about using contractions?"
- Stripe, PayPal or HubSpot: "Show me revenue trends for the past quarter"